**Passing credentials to a private MCP server behind a tunnel**

A private Model Context Protocol (MCP) server that demands a bearer token or OAuth still demands it when reached through an MCP tunnel on Claude Platform, a research-preview feature. That authentication is independent of the tunnel, which only transports encrypted traffic, whether the caller is the Messages API or Claude Managed Agents. Provide the credential the usual way for MCP servers. For a Messages API request using the MCP connector, the `mcp_servers` option to set is `authorization_token`.